**Flashcards: Claude fallback credit (Messages API)**

Fallback credit is a token, returned with a refusal, that makes a retry on another Claude model cheaper.

*Which beta enables it, and on which requests?*
`fallback-credit-2026-07-01`, sent on the request that might be refused and again on the retry.

*How long do you have?*
Five minutes. Within that time, send the same request to a permitted fallback model.

*Where is the token?*
In `stop_details`, when its `type` is `"refusal"`. Copy `fallback_credit_token` into the retry parameter of the same name. The neighboring field, `fallback_has_prefill_claim`, tells you whether the partial answer can be continued.

*Does every refusal include one?*
No. A retry without a token can rerun server tools and charge for them again.

*Which tokens get cheaper?*
Those that the refusing model read from its prompt cache, now billed at the read price. The refusal and the retry's remaining tokens keep their usual cost.

*What does that look like in dollars?*
For 100,000 cached tokens and a fallback model at $5 USD per million input tokens, $0.625 USD becomes $0.05 USD. Cache read prices differ by model, so other models give other results.

*Which models support it?*
Fable: `claude-fable-5`, `claude-fable-5-1`, `claude-fable-5-2`. Mythos: `claude-mythos-5-1`, `claude-mythos-5-2`. Opus: `claude-opus-5`, `claude-opus-5-5`, `claude-opus-5-6`. Sonnet: `claude-sonnet-5-5`, `claude-sonnet-5-6`.

*Which platforms, and at what status?*
All are beta: Claude API, Claude Platform on AWS, Amazon Bedrock, Amazon Bedrock (bedrock-runtime), Microsoft Foundry, Claude Models on Google Cloud (Anthropic managed) and Claude Models on Google Cloud (Google managed).

*What is the token bound to where there are no workspaces?*
Your caller identity. That is the case on Amazon Bedrock and on Claude Models on Google Cloud (Google managed).